**Q: Workspaces are created and routing code is written for our zero data retention offering on Claude's Covered Models. How can I verify it before real customers hit it?**

Run two checks before sending customer traffic in this Legacy ZDR (zero data retention) setup. First, on the Data retention page in the Claude Console, confirm that your "All other customers" workspace has 30-day retention and your "Eligible customers" workspace doesn't. Second, send a test Covered Model request through both workspaces and read the `anthropic-workspace-id` response header, which shows which workspace handled the request. Should the "Eligible customers" workspace return a 404 or 400 error, don't turn on 30-day retention to clear it.